Priya runs online cooking classes, and a contractor is building her a Windows app that joins each class and processes its video. She has two questions: can she still keep a saved copy of the class, and what will her students be shown?

The Windows raw video capture guide in the Zoom plugin for Claude answers both, and the answer depends on the Zoom Meeting SDK method that the contractor picks. Raw Recording, the method based on local recording permission, disables local `.mp4` recording for the SDK user, meaning the user that the app joins as. The host can still cloud record, so Priya keeps that option in classes she hosts. Raw Streaming, the method based on live streaming permission, changes the notice: other participants see a "live streaming" notification instead of a "recording" one.